No generative media model is used to compose the room plans, says the Claude marketplace listing of one plugin that turns room briefs into top-down furniture plans with style palettes. This statement about method comes from the listing itself. The plugin that makes it is Interior Design AI, which keeps its finished plans in the user's MegaScenes library.